Ignoring transcripts alone does not finish the cleanup when a Claude app's eval goes into git. Other derived and bulk output should stay untracked too, under the recommended commit offered by `/claude-api build-eval` in the claude-api skill. Three more entries handle it alongside the transcript pattern `**/traces/`: the generated report `report.html`, the file `state.json`, and the directory `trajectory/`. With those lines in `.gitignore`, the commit carries the runner, inputs, grader and the remainder of `.claude/hillclimb/<flow>/`.